Why do 25 tool calls made in parallel keep a prompt cache hit on the Claude API, while a long loop of one-at-a-time calls can lose it? Parallel calls arrive as consecutive `tool_use` blocks followed by consecutive `tool_result` blocks, and each consecutive run counts as a single position. Sequential loops keep adding new positions. The count matters because of the lookback window, which limits every `cache_control` breakpoint to 20 positions when it searches backward for a prior cache entry.